**If my Claude Managed Agents agent only uses the file tools and I leave web search and web fetch off, does its HIPAA status change?**

No. Claude Managed Agents (beta) is not eligible for HIPAA, and that applies to all Managed Agents sub-features. The agent toolset is one of those sub-features, so limiting an agent to built-in tools like `read`, `write`, `edit` and `glob` leaves the status as it is. Don't carry over the exception from zero data retention (ZDR) either. The ZDR status has a carve-out for self-hosted Managed Agents under Legacy ZDR, while the HIPAA status is stated for every sub-feature with no such carve-out.